A project administrator might hold `roles/claude.admin`, click **Open Claude Console** in Claude Models on Google Cloud (Anthropic managed), and still be turned away by Google. The decision in that case belongs to the company's Google Workspace or Cloud Identity administrator, whose app access settings can keep people out. The person regains access only once that administrator allows the app. These settings reach the Claude Console because Google handles it as a third-party app.